Skills, plugins, rules, agents, commands and the `CLAUDE.md` memory file under `~/.claude/` are files Claude Code depends on, so they remain readable even when Claude's file tools are barred from reading other paths beyond the working directories. That restriction is switched on by setting `permissions.blockReadsOutsideWorkingDirectories` to `true`, which needs Claude Code v2.1.257 or later.